**Turning off a Claude API key permanently**

When an API key should stop working and never come back, the Claude API offers a single request for the job. A POST to the key's path under `/v1/organizations/api_keys/`, followed by `/revoke`, disables the key permanently, and there is no way to reverse the action afterward. This endpoint is named Revoke API Key.

```
POST https://api.anthropic.com/v1/organizations/api_keys/{api_key_id}/revoke
```